**Q: A teammate wants to delete the `Betas` line from our `client.Beta.Files.List` call as redundant, since we're already going through `client.Beta`. We filter by session. Can it go?**

Keep it. In the C# SDK, the Claude Managed Agents (beta) methods under `client.Beta` do add their beta header themselves, which is probably what your teammate has in mind. Filtering a file listing by session is the case that needs more: `ScopeID`, the parameter that limits the list to one session's files, requires `Betas = ["managed-agents-2026-04-01"]` written explicitly in that same request.

```csharp
var files = await client.Beta.Files.List(new()
{
    ScopeID = session.ID,
    Betas = ["managed-agents-2026-04-01"],
});
```

Treat the two properties as a pair whenever you list what an agent wrote to `/mnt/session/outputs/`.